`client.messages.stream()` in the Anthropic Python SDK returns a `MessageStreamManager`. That object is a context manager, and entering it yields a `MessageStream`, which can be iterated, emits events and accumulates messages as the response arrives. With the async client it looks like this:

```python
from anthropic import AsyncAnthropic

client = AsyncAnthropic()

async with client.messages.stream(
    max_tokens=1024,
    messages=[{"role": "user", "content": "Say hello there!"}],
    model="claude-sonnet-5-6",
) as stream:
    async for text in stream.text_stream:
        print(text, end="", flush=True)
    print()
```

The synchronous client offers the same interface, with `async` and `await` left out.